**Q: I'm in-house counsel, and when I tried `/ai-governance-legal:matter-workspace` I was told workspaces are off. Did something break during setup?**

Nothing broke. When `Enabled` is `✗` under `## Matter workspaces` in the practice-level CLAUDE.md, the matter-workspace skill of Anthropic's ai-governance-legal plugin (claude-for-legal repository) does not run. The skill tells Claude not to raise an error in that case, since the disabled state is the expected one for an in-house practice with a single client. Claude is instead told to explain that workspaces are off and that the plugin works from practice-level context automatically. If you actually serve multiple clients, the suggested step is to re-run the setup interview and select a private-practice setting:

```
/ai-governance-legal:cold-start-interview --redo
```

Otherwise you don't need the command at all.